**Briefing: List Agent Versions on Amazon Bedrock**

Anthropic's beta API reference has an Amazon Bedrock version, and its agents area includes a page titled "Versions (Amazon Bedrock)". That page is published on platform.claude.com at `https://platform.claude.com/docs/en/api/beta/bedrock/agents/versions`, and it documents an operation named List Agent Versions.

The operation is an HTTP endpoint, meaning a combination of a request method and a URL path:

```
GET /anthropic/v1/agents/{agent_id}/versions
```

**Purpose.** List Agent Versions returns a listing of the versions of one agent.

**Method.** The request uses `GET`.

**Target.** The agent is named by `agent_id`, which is a path parameter: a value written into the URL path itself, in the position marked by the braces. Because the path holds a single `agent_id`, a request concerns the versions of that one agent.

**Scope.** This path, which begins with `/anthropic/v1`, is the one given for Amazon Bedrock, and the documentation for it sits in the beta part of Anthropic's API reference. A developer who wants an agent's versions through Amazon Bedrock therefore needs the agent's identifier and sends a `GET` request to the path above.